The Binder Gauntlet guide, the README for the `binder-gauntlet` skill in Anthropic's `anthropics/life-sciences` repository, covers designing and checking de novo miniprotein binders. Its first mark of a good run is a binding site backed by structure. The run's report must name residues that exist in the deposited structure entry and explain what binding at that site would do. The guide rejects "A hydrophobic patch" as a reason and accepts "The face PD-1 engages in entry 4ZQK, so a binder there competes with PD-1".